**Q: So bluesky-content-repurpose-calendar queues up my Bluesky posts on a schedule, correct?**

Not correct. The `bluesky-content-repurpose-calendar` skill, part of the Bluesky Posts Skills plugin by Automations.app, plans a calendar and does no scheduling or publishing. What it produces is a balanced Bluesky editorial calendar, meaning a plan for upcoming content. It builds that plan from existing approved assets, so the starting material is content that you already have and that has been approved. Scheduling the posts and publishing them on Bluesky are steps that fall outside this skill.